**Our production traffic runs on `claude-sonnet-5-6`, with some Fable experiments on the side. Can both get server-side context summarization?**

Yes, provided the Fable version is on the supported list. The Claude API feature you're describing is compaction, which summarizes earlier context on the server when input tokens reach a trigger (150K by default). It is in beta and supported on these models:

- Fable and Mythos versions 5, 5.1 and 5.2
- Opus 4.6 and later
- Sonnet 4.6 and later

`claude-sonnet-5-6` falls within the Sonnet range, and `claude-fable-5-2` is covered too. An Opus or Sonnet version older than 4.6 is outside the list. Because the feature is beta, Python code calls it through `client.beta.messages.create` with `betas=["compact-2026-01-12"]`.